# The budget stop and `billing_error` compared

Two stops in Claude Managed Agents (beta) sound like money problems, yet they treat scripts very differently. This comparison covers the primary thread of a session with async tools, where the agent does its tool work in scripts that make calls. A stop is a condition, such as the budget, a refusal or certain errors, that halts a turn.

| | Budget | `billing_error` |
| --- | --- | --- |
| New calls from scripts | Fail, with no event | Can run |
| Your next message | Gets a 400 error | Leaves scripts open |

**New calls.** The budget is one of just two stops that fail new calls. The other is a refusal, after which calls fail until the agent produces a response that isn't a refusal. After a `billing_error` calls remain possible, with one caveat: the `auto` permission policy can deny a call on account of that error.

**Scripts and messages at the cap.** At the budget, the server ends some scripts on its own. A message that the API accepted moments before the cap isn't read right away. It waits at least until you raise the budget or remove it.

**A call that waits for your answer.** After either stop, the thread idles with `requires_action` when a call waits on you. What follows differs:

- At the budget, you answer, the script either continues or is ended by the server, and `budget_reached` arrives once no script is open.
- After a `billing_error`, or any other non-budget stop, no later idle event carries the stop's own reason. The agent can continue after your answer or message, and a subagent's thread in this position doesn't terminate.